**Dog food results that start talking back**

Pet owners on a supply store's app describe what they need, such as a chew toy for a teething puppy, and a Claude-powered finder shows product cards from the store's catalog. Marketing now wants whatever Claude writes in response to appear above the cards, unfiltered, so the app feels friendlier. The cards would stay exactly as they are.

That addition changes the classification on Claude Platform, where offerings are promptable or non-promptable according to what end customers can do. A shopping assistant is non-promptable if it returns catalog listings, and the reason is its limited output. It is promptable if it returns Claude's unrestricted replies alongside those listings. Keeping the product cards on screen does not preserve the earlier label. The developer can go on returning listings alone and stay non-promptable, or ship the unrestricted replies and classify the finder as promptable.